An `Agent` deny rule, which stops Claude from starting subagents with the Agent tool in Claude Code, can be set in either of two places. One is the `deny` array in your settings, and the other is the `--disallowedTools` CLI flag on the command line. The settings below deny the Explore subagent by name:

```json
{
  "permissions": {
    "deny": ["Agent(Explore)"]
  }
}
```